A rooftop bar's staffing app in Java needs Claude to check the forecast and total two shift headcounts. Both tools are built as `BetaRunnableTool` values, but the developer can't find a separate list argument for them, and the editor offers imports from more than one package.

The Java tool runner (beta), which executes tools and continues the exchange automatically, receives tools inside the request through `.addTool(...)`. Import `MessageCreateParams` from `com.anthropic.models.beta.messages` and `Model` from `com.anthropic.models.messages`.

```java
BetaToolRunner runner = client.beta()
    .messages()
    .toolRunner(MessageCreateParams.builder()
        .model(Model.CLAUDE_OPUS_5_6)
        .maxTokens(1024)
        .addUserMessage("Weather in Austin, TX? Also, 7 + 5 staff?")
        .addTool(getWeather)
        .addTool(calculateSum)
        .build());

for (BetaMessage message : runner) {
    IO.println(message);
}
```

The returned `BetaToolRunner` is iterable, so a for-each loop reads each `BetaMessage`.